The Users tab in OneLogin is where people are assigned to the Claude app for single sign-on. An admin has two methods: assign individual people, or use Rules, which assign people automatically based on their role or group. This assignment step is part of OneLogin setup for Claude Team plans, Enterprise plans, and Console organizations that have a parent organization, and it comes just before verifying the setup.